**How do I confirm that Claude Desktop picked up my `behavesAs` mapping?**

Generate a diagnostic report. In Claude Desktop on third-party (3P), `behavesAs` is the `inferenceModels` field that maps an unrecognized model ID, such as a gateway routing alias, to the Claude model behind it. To check the value:

1. Go to **Help > Troubleshooting > Generate Diagnostic Report**.
2. Click **Export to file**.
3. Open the saved `.zip` file, and then open `model-selection.txt`.

Find the entry's `behavesAs` line, which says whether the picker uses the value. The text `(the picker offers that model's options)` means that it does. The field requires Claude Desktop 4.29.0 or later.